Nine tools whose names begin with `get_` and one whose name begins with `search_` make up a set of ten for working with a brokerage account from Claude. Three names refer to the account: `get_account_balances`, `get_account_positions` and `get_account_summary`. Two refer to prices: `get_price_history` and `get_price_snapshot`. The others are `get_order_instructions`, `get_orders`, `get_trades`, `get_portfolio_allocation` and `search_contracts`. All ten belong to the Interactive Brokers (IBKR) integration in the Claude marketplace.